**Q: I want to fork claude-desktop-buddy. Where do the main loop and the ASCII pet code live?**

Both are in the firmware's `src/` folder. In Anthropic's claude-desktop-buddy repository, `main.cpp` holds the loop, the state machine and the UI screens. `buddy.cpp` holds the ASCII species dispatch and the render helpers, where a species is one kind of ASCII pet. The `buddies/` folder has one file per species, and each file contains seven animation functions.

```
src/
  main.cpp       — loop, state machine, UI screens
  buddy.cpp      — ASCII species dispatch + render helpers
  buddies/       — one file per species, seven anim functions each
```

Every pet has seven animations: sleep, idle, busy, attention, celebrate, dizzy and heart.